Code that parses Claude usage or cost reports needs to learn three things from each record: when it happened, what it describes, and how much was consumed. In the beta Usage and Cost Analytics API, the time span is read from `starting_at` and `ending_at`, and the description (model, workspace and all other dimensions) from `group`. The numbers sit under `usage`, or under `cost` when the cost endpoint produced the row. This Python SDK line touches all three parts of a usage row:

```python
print(f"{row.starting_at} {row.group.model}: {row.usage.total_tokens}")
```